Tools serve Claude in two ways in the Claude API: they act and they fetch. For actions with side effects, such as sending an email, writing a file or updating a record, Claude can describe the step, but only a tool performs it. For data, anything outside Claude's training or specific to the developer's system has to be retrieved by a tool. Current prices, today's weather and the contents of a database all fall in that second group.